`process_query` is the core query method of `MCPClient` in the Rust Model Context Protocol (MCP) tutorial client (2026-07-28). It needs an active session and otherwise fails with "Client is not connected to any server". With a session in place, it starts the message history with one user message holding a text block, then makes the initial Claude API call with the tools.

```rust
async fn process_query(&mut self, query: &str) -> Result<String> {
    let session = self
        .session
        .as_ref()
        .context("Client is not connected to any server")?;

    let mut messages = vec![Message::user(vec![json!({"type": "text", "text": query})])];
    let mut final_text = Vec::new();

    // Initial Claude API call with tools
    let mut content = self.request_model(&messages).await?;
```